The `/chronology` skill in Anthropic's litigation-legal plugin (GitHub repository anthropics/claude-for-legal) builds a timeline of dated events from a matter's documents, and it can draw on eDiscovery platforms. It names four of them: Everlaw, Relativity, DISCO and Aurora. When a connector to the platform is available, the skill pulls documents by custodian and date range. When no connector is available, the user provides an export for the skill to read.